**My teammate can sign in to the Claude Console through AWS, so I figured she can already register and see our encryption keys. Right?**

Not necessarily. For customer-managed encryption keys (CMEK) on Claude Platform on AWS, signing in, adding a key and viewing keys are covered by separate permissions on the IAM principal she signs in with:

- Signing in takes `aws-external-anthropic:AssumeConsole`.
- Adding a key takes `aws-external-anthropic:RegisterKey`.
- Viewing keys takes both `aws-external-anthropic:ListKeys` and `aws-external-anthropic:GetKey`.

A successful sign-in shows only that she has the first of these. Check her principal for `RegisterKey` if she will add the AWS KMS key, and for the `ListKeys` and `GetKey` pair if she will look at keys. Attaching a key to a workspace is a further step with its own required permissions.